**Q: Am I right that a moral rights waiver matters a lot more when the counterparty is in Canada or the EU than in a purely US deal?**

That matches the position of the `ip-clause-review` skill in Anthropic's claude-for-legal `ip-legal` plugin. The skill notes that EU member states, Canada and many other jurisdictions recognize moral rights, while the US recognizes a narrow version for visual art. It says a waiver or a non-assertion covenant matters in two situations: when the agreement is governed by the law of a moral-rights jurisdiction, or when it has counterparties in one. Governing law is therefore not the only trigger, because a counterparty's location counts too. The waiver is one of the items Claude examines in the skill's assignment gap check, and one sample finding reads "no moral rights waiver and governing law is France".